**Is there a universal standard for resolution time and survey scores that I can paste into the goals for our Claude routing rollout?**

For resolution time, no single standard exists. Average handling time, meaning how long a ticket takes to resolve from start to finish, varies widely by industry and complexity. Many organizations aim to keep it under 24 hours for non-critical issues, and efficient routing can reduce it significantly.

Survey scores have a clearer target. Customer satisfaction (CSAT) scores, often measured through post-interaction surveys, reflect overall happiness with the support process. Aim for 90 percent or higher, with top performers often reaching at least 95 percent. Both criteria can apply whether or not an LLM handles the routing.